**Claude as a one-stop solution for PDF information**

Claude, used through the Claude API's PDF support, serves essentially as a one-stop solution for extracting information from PDF documents. The reason is its range: it handles text throughout the file, embedded images and charts, tables with their data relationships, and document structure and formatting. That range suits several kinds of need, including summaries, data analysis and extraction of specific content from a document.